**A rollout with an identifier left out**

Hana is setting up Claude Desktop on 3P for a small architecture studio. She registered an app in Microsoft Entra but deployed the managed configuration before copying over the app's identifier, planning to add it later. The designers now see no Microsoft 365 connector in settings and have nothing to sign in to.

The local Microsoft 365 connector, which runs on each device and calls Microsoft Graph directly, needs both `tenantId` and `clientId` in its entry. When either is missing, Claude Desktop rejects the entry while parsing configuration, so the connector doesn't appear.

Hana adds both values. The client ID must belong to an app registered specifically for local mode, not the desktop client app used for the remote connector. On the studio's Macs, `main.log` in `~/Library/Logs/Claude-3p/` has a line naming any dropped entry.